A university lab's research programmer is porting a teaching assistant from TypeScript to Python. The old code chose Claude's response style with a nested object, `settings: { outputStyle: "Explanatory" }`, and she needs the equivalent.

In the Python Claude Agent SDK, `outputStyle` is also set through the `settings` option, but the value takes one of two forms: a JSON string, or a path to a settings file that sets `outputStyle`. The key names an output style, which is a saved set of instructions that changes Claude's role, tone, and output format. With the JSON string:

```python
from claude_agent_sdk import ClaudeAgentOptions

options = ClaudeAgentOptions(
    settings='{"outputStyle": "Explanatory"}',
    setting_sources=["project"],
)
```

The key stays in camelCase inside the JSON. Output styles are loaded when the options include `setting_sources=["user"]` or `setting_sources=["project"]`.